**We kept the default `anthropic` provider and route through a company gateway. The credential resolves, yet no turn succeeds, and the gateway complains about a fallback header. Must we move to the `gateway` provider?**

A single setting addresses this case. On a self-hosted Claude Managed Agents server, a gateway named in `ANTHROPIC_BASE_URL` might reject the server-side fallback field or header. When that rejection is why every turn fails, set `inference.model_fallback` to `false` in the server's settings file:

```yaml
inference:
  model_fallback: false
```

Restart your servers afterward, then run another turn. Confirm the cause first, because the setting is meant for this rejection specifically. A model that your account hasn't enabled is a separate problem, and it appears as a `session.error` on the first turn that uses that model.